**Q: Surely the quickest way to start prospecting is to ask me who my ideal customer is. Isn't that how the lead-finder skill in Anthropic's Small Business plugin begins?**

No. The lead-finder skill lists that question as a mistake to avoid. Its reasoning is that owners describe who they wish they sold to, while the data describes who actually pays, and the gap between the two is usually the whole insight. A self-description also tends to be vague, as in this exchange that the skill's gotchas file marks as bad:

```
Claude: "Who's your ideal customer?"
Owner:  "Mid-size commercial clients, really anyone who values quality."
```

An answer like that produces a search with no usable filters. The skill instead tells Claude to build the profile from the owner's customer records.